**"Variance and driver" and "draft the talking points" in a Claude Cowork review prompt**

Two phrases in the Claude Cowork outside counsel review prompt shape its output. Asking for "the variance and driver" gets both the gap against budget and its cause, so each over-budget row names the activity that pushed the matter over. Closing with "draft the talking points" turns the analysis into the prep that the user would otherwise write, and the partner conversation starts from substance.